**Context editing entry point, Claude API Java SDK**

Q: Which builder method turns on context editing, and what are my strategy options?

A: Call `.contextManagement(...)` on the request and give it a `BetaContextManagementConfig`. Context editing is a beta feature in the Java SDK, so the request has to go through `client.beta().messages()` with `MessageCreateParams` from `com.anthropic.models.beta.messages`, the package that also holds `BetaContextManagementConfig`. The edit strategy, meaning the kind of content that gets cleared, is one of two classes: `BetaClearToolUses20250919Edit` for tool uses, or `BetaClearThinking20251015Edit` for thinking.

```java
.contextManagement(BetaContextManagementConfig.builder()...)
```

Running `javap` on the edit class shows its exact setter names.